**Nightly job ends up with holes where requests were declined**

*My Python script summarizes documents overnight, and a few calls return `stop_reason: "refusal"`. Can the Anthropic SDK hand those to a second model for me?*

Yes. The Anthropic SDK includes a refusal-fallback middleware. Middleware is code that the SDK runs before a request goes out and after the response arrives. When a request made through `client.beta.messages` is declined with `stop_reason: "refusal"`, this middleware automatically sends it again to a fallback model, so you write no retry logic of your own.

Two limits apply. The middleware does nothing until you register it. And if your script streams responses, the middleware can return the refusal to your code without sending the request a second time.